The longest single stretch in quote turnaround is usually the wait for the customer's answers, which often lasts days. That is the view taken in the Claude for Manufacturing plugin, whose quoting chain is designed around the wait: the first five steps run when the request for quote arrives, and then the work pauses. Assuming the whole chain can be finished in one sitting is named as its main way of going wrong by `rfq-to-quote`, the skill that runs it.